**Getting better Claude Code answers without writing longer prompts**

Polishing the wording of a prompt pays off less in Claude Code than showing Claude the relevant material. An engineer chasing a bug is better served by pasting the actual error or log output into the prompt, or by pointing Claude at the code involved. The way to point at code is the @-reference: `@file` for one file, `@directory/` for a folder. A first attempt that hallucinated is usually a context problem, and re-running the original prompt with proper @-context typically resolves it.